Five scripts accompany the plugins and cookbooks in Anthropic's Claude for Legal repository on GitHub. The three Python files are `validate.py`, `orchestrate.py` and `lint-tool-scope.py`, and the two shell files are `deploy-managed-agent.sh` and `test-cookbooks.sh`. Anyone looking for them in anthropics/claude-for-legal will find all five together in the directory named `scripts/`, at the top level of the repository.